**My `skills` list for a Claude request has grown to 23 entries. Will that go through?**

*It's one Messages API call, and I've been adding Agent Skills as features pile up.*

Twenty-three is over the limit. A single Messages API request can include up to 20 Agent Skills (folders of instructions, scripts, and resources that extend Claude), so at least three have to come out of that call. The entries live in a `skills` array inside the request's `container` parameter. A two-Skill value in Python looks like this:

```python
container={
    "skills": [
        {"type": "anthropic", "skill_id": "docx"},
        {"type": "anthropic", "skill_id": "pdf"},
    ]
}
```

The cap is counted per request, so each call can select the Skills that its job needs. The code execution tool must also be in the request's `tools` array.